`claude-review.yml` and the jobs in `test-*.yml` are examples of jobs that call Claude in the anthropics/claude-code-action repository. On a pull request from a fork whose author lacks write access, they show as skipped. Claude Code Action's contributing guide warns maintainers checking the result that this status doesn't mean the jobs passed. The `test-*.yml` jobs run on `main` after the merge.